A wedding planner's inbox script correctly detects messages from venues, but it only prints to a console she never looks at. She also wants cancellations to stand out from routine updates.

Her script is a listener in the email-agent demo (Anthropic's claude-agent-sdk-demos repository), an event-driven TypeScript file whose handler receives a `ListenerContext` called `context`. To show a notification to the user, the handler calls `context.notify(message, options?)`. The second argument, of type `NotifyOptions`, is optional and has one optional field, `priority`, which sets the priority for notification display: `"low"`, `"normal"` or `"high"`. The basic form is `await context.notify("Notification message", { priority: "high" });`.

For her case:

```typescript
if (email.subject.toLowerCase().includes("cancel")) {
  await context.notify(`Cancellation: ${email.subject}`, { priority: "high" });
} else {
  await context.notify(`Venue update: ${email.subject}`, { priority: "low" });
}
```

The method returns `Promise<void>`, so each call is awaited.